**The Number Management inventory in the Zoom plugin**

Anthropic's GitHub repository `anthropics/knowledge-work-plugins` holds a partner-built Zoom plugin at `partner-built/zoom-plugin`, a Claude plugin for planning, building and debugging Zoom integrations. One of its reference files, `skills/rest-api/references/number-management.md`, is an endpoint inventory for the Zoom Number Management API. It mirrors the official Zoom API Hub OpenAPI document for that product area, which is published at https://developers.zoom.us/api-hub/number-management/methods/endpoints.json.

The methods and paths in the file are generated from the `paths` object of that official document. The file describes its own job as endpoint discovery and inventory. It points readers to the `../examples/` folder for orchestration patterns and says that folder is not the canonical source of path names.

Every request goes to the base URL `https://api.zoom.us/v2`, and every path in the inventory starts with `/number_management/`.

Three counts describe the size of the API. An operation is one HTTP method on one path, and there are 28 of them. A path template is a path that may contain a placeholder in braces, and there are 17. A tag is a named group of operations, and there are 6:

| Tag | Operations |
|---|---|
| Cloud Peering Provider Exchange | 5 |
| Phone Numbers | 6 |
| Phone Plan | 1 |
| Setting | 4 |
| SMS Campaigns | 4 |
| SMS Consent | 8 |

Operations outnumber path templates because several paths accept more than one method. SMS Consent is the largest tag and Phone Plan is the smallest.